"Draw what you think is happening and tell me why." That single drawing or oral prompt closes a K–2 science lesson as its Exit Ticket. Leading up to it, students construct the explanation themselves in a whole-class discussion built on their observations, with the teacher holding the answer back, and then draw a model covering both the visible and the inferred. Classes confirmed as using OpenSciEd revise a consensus model on the wall. The design comes from the science reference of the `k12-lesson-plan-creation` skill in anthropics/k12-teacher-skills.